The target metric of `/claude-api hillclimb`, the workflow that improves a Claude-powered app by repeated code changes and eval reruns, can be any of three numbers. The quality score is the usual one, and the aim is to raise it. Cost and latency are targeted just as often, and there the aim is to lower them. A cost or latency goal carries a condition: quality must hold while the number comes down.